**The Explore agent in Claude Code always runs on haiku, right? I've been assuming its model is separate from whatever I pick for my session.**

That was true earlier, but Claude Code 2.1.198 (July 1, 2026) changed it. In that release the built-in Explore agent began inheriting the main session's model, capped at opus, instead of running on haiku. Your session's model choice therefore carries over to Explore, with opus as the ceiling.

A related change shipped in the same version. Subagents and context compaction began inheriting the session's extended thinking configuration, which was reported as improving output quality on delegated tasks. Your thinking settings for the session therefore reach subagents and compaction too.